**Three-slot template, one photo. What does canva-creator have Claude do?**

The canva-creator skill in Anthropic's small-business plugin tells Claude to build its manifest, the list of images the designs need, slot by slot instead of one row per design. Claude then states the gap openly and offers three options:

```
The "3-product carousel" template has 3 image slots. The brief gave me
1 photo. How should I fill the other 2?

1. Reuse the same photo across all 3 slots
2. I'll send you 2 more photos
3. Pick a single-image template
```

Claude waits for the owner's choice before generating, so that Canva's placeholder graphics do not ship in the empty slots.